`site_setting` is the resource name in the granular OAuth scopes for Zoom Phone site settings, as tabulated in the Zoom plugin's `granular-scopes.md` in Anthropic's knowledge-work-plugins repository. Four actions use it: `phone:read:site_setting` gets a phone site setting, `phone:write:site_setting` adds one, `phone:update:site_setting` updates one and `phone:delete:site_setting` deletes one. None of the four is listed bare; each carries `:admin` or `:master`, for example `phone:update:site_setting:admin`.